**Q: In my TypeScript channel server I do `await mcp.notification(...)` and then log "Claude handled it". The promise resolved, so Claude processed the event, right?**

It doesn't mean that. Claude Code sends no acknowledgment for channel notifications. The `await` on `mcp.notification()` resolves at the moment the message is written to the transport between your MCP server and Claude Code, not when Claude has read or acted on it.

A log line such as "event written" would be accurate at that point. The event may still be queued while Claude is busy, or it may have been dropped silently if the session hasn't loaded your server as a channel or organization policy blocks it. For real confirmation, track event state in your server and expose a reply tool that Claude can call to report status. Channels are in research preview.